Allow roughly 2 hours for the **Continue with Claude** dialog box to stop appearing for your connector's users, matching the wait for it to reach them at launch. The way to withdraw it is a request to Anthropic support, which disables sign-up from your connector, a feature of signing in with Claude that is in beta.